Consider a project whose eval exercises its interactive Claude API path but never its nightly job. Passing results can support an effort or model change on the interactive path, yet they say nothing about the nightly workload. A tradeoff lever there, meaning a change that exchanges cost for intelligence, waits for an eval of its own. `/claude-api cost-optimize` follows this rule because an eval's validity ends at the traffic class, or workload, that it covers.